An update to `injection_location` changes only the fields it names. On a Claude Managed Agents environment-variable vault credential, that object holds the `header` and `body` switches for where the secret is substituted, and the two merge individually:

```json
{"injection_location": {"body": false}}
```

This disables body substitution, and `header` keeps whatever value it had. A session that is already running picks up the change on its next operation. Creation behaves differently: there, a field omitted from the object defaults to `false`.